Searching the repository for an old model name turns up nothing, yet the platform lead at a ticket-resale marketplace suspects that some forgotten service still calls a Claude model that is scheduled to shut off. Several teams set model names in environment variables that never reach version control.

Claude Console can audit actual API usage, which shows what is being called regardless of where the name is configured:

1. Go to the Usage page in Claude Console at https://platform.claude.com/spending/api-usage.
2. Click **Export**.
3. Review the downloaded CSV, which breaks usage down by API key and model.

Filtering the CSV for deprecated models (those still functional but no longer recommended) shows which API keys are sending the traffic. The lead can match each key to a team and prioritize those updates to newer models before the retirement date.